About 10% extra slack in the text container is the allowance for a font that a user requests but that falls outside the list of fonts known to preview at true width. The font goes where the user asked, and the LibreOffice preview's text-fit for those elements is not to be trusted. Georgia, Trebuchet MS, Impact, Arial Black, Garamond, Consolas and Palatino Linotype are unreliable in this way, and Calibri Light is counted with them since its substitute differs between environments; with slack, they suit titles and accents. Anthropic's pptx skill for Claude, in anthropics/skills, calls them "QA-unreliable fonts."